Priya maintains the developer handbook at a small logistics firm, and each month she writes a note on what changed in the team's tools. Two consecutive updates to their terminal coding assistant have arrived, and she wants to know whether either one brought a new command or setting that she must document.

The changelog for Claude Code, Anthropic's agentic coding tool, gives her little to add. Version 2.1.350 has a single entry, "Bug fixes and reliability improvements", and version 2.1.351 has the same single entry. Neither release names a feature, a setting, a removal or a particular bug. Priya can record both versions with that one line. For itemized changes she has to look at the neighbouring releases, 2.1.349 and 2.1.352, which each list their additions and changes one by one in `CHANGELOG.md` in the anthropics/claude-code repository on GitHub.